Five inputs feed the Terraform run that builds a Google Cloud bucket for customer-owned storage under Enterprise Frontier Safeguards (beta): `project_id`, `project_number`, `organization_id`, `bucket_name` and `region`. Beforehand, run `gcloud auth login` and `gcloud auth application-default login`, then use `gcloud services enable` with `--project` for `storage.googleapis.com`, `cloudkms.googleapis.com` and `iam.googleapis.com`. Working where `customer-bucket-setup-gcs.tf` is saved, finish with these commands:

```bash
terraform init
terraform apply \
  -var "project_id=acme-claude-storage" \
  -var "project_number=123456789012" \
  -var "organization_id=8a3f2c1e-5b7d-4e9a-a1c6-2f4e8d0b7c35" \
  -var "bucket_name=acme-claude-retention" \
  -var "region=us-east5"
```